**Q: What's in the `claude_agent_sdk` folder of Anthropic's claude-cookbooks repo?**

That directory of the anthropics/claude-cookbooks GitHub repository is a collection titled "Building Powerful Agents with the Claude Agent SDK". It holds recipes for building agents with the Claude Agent SDK, and its README links to the SDK's Python repository, `anthropics/claude-agent-sdk-python`. The range runs from core SDK fundamentals to multi-agent orchestration and production deployment. The recipes in its foundations sequence are Jupyter notebooks, such as `00_The_one_liner_research_agent.ipynb`, `01_The_chief_of_staff_agent.ipynb` and `02_The_observability_agent.ipynb`, and those three each come with a folder of companion code.